**Migration checklist: breaking changes in Anthropic Ruby SDK 0.1.0-alpha.1**

This checklist covers Ruby code written against the Anthropic Ruby SDK (anthropic-sdk-ruby) before its 0.1.0-alpha.1 release of 2025-04-08. Each numbered item was a breaking change in that version.

1. **Ruby version.** Confirm that the interpreter is Ruby 3.1 or newer. The release made 3.1 the lowest supported version because it was then the oldest Ruby not yet at end of life.
2. **Model class names.** Models that belong to deeply nested resources became nested themselves, and the top-level type aliases pointing to relocated classes were removed. Update references that relied on those aliases.
3. **Method arguments.** Path parameters that are not in the last position of the URL path moved into the params argument. Request options signatures were also reworked.
4. **Rescue clauses.** The error hierarchy became flatter, so check every `rescue` that names an SDK error class.
5. **Enums.** Const enums were introduced, and the type definitions for Sorbet (a static type checker for Ruby) switched to tagged enums. Rerun the type checker after upgrading.
6. **Stream loops.** `Stream` objects gained support for `for` iteration:

```ruby
for item in stream
  # handle each item
end
```

Several non-breaking changes from the same release are worth testing during the upgrade. The `to_enum` and `enum_for` built-ins were fixed for pagination classes. Typing manifests began shipping inside the gem release, Sorbet signatures consistently accepted `AnyHash` types in parameter positions, and generics were supported for Solargraph, a Ruby code-intelligence tool.